**Q: Curious what is physically kept around when Claude caches a prompt. Is it my text?**

Prompt caching on Claude Platform is eligible for zero data retention (ZDR), and your prompts and Claude's outputs are not stored. Two things are held: KV cache representations and cryptographic hashes. Both stay in memory for the cache TTL (time to live), which is the entry's lifetime of 5 minutes by default or 1 hour with the longer cache duration. After the entry expires, they are promptly deleted.

The eligibility comes with an exception: restrictions apply to Covered Models. If ZDR matters for your setup, check whether the model you use is a Covered Model.